Last month an administrator at a design agency saved an API key so that Claude could reach the project tracker from Slack. Today he needs the same key for an unrelated script, and he returns to the setup screen hoping to copy it. The value isn't shown.

Nothing is broken. In Claude Tag, which runs Claude in Slack channels, the credential setup screens are write-only, so a saved credential is not displayed again. The key is kept in a separate credential store. Agent Proxy, the network layer between Claude's sandbox and external hosts, retrieves it from there and injects it when an outbound request matches a rule.

The setup screen can't serve as a lookup for old keys. For his script, he has to get a key from somewhere else, such as the tracker that issued it.